**Archive vs. delete for a Managed Agents session: which one can I undo?**

Neither. Archiving sounds temporary, but in Claude Managed Agents it is not reversible: the session becomes read-only and stays that way. Deleting goes further and permanently removes four things, namely the session itself, its event history, its container (the isolated compute instance where the agent's tools run) and its checkpoints.

Choose archive when you are finished with a session but may want to read it later. Choose delete when none of it should remain. If you might continue the conversation, do neither. With the `ant` CLI, where `$SID` holds the session ID:

```sh
ant beta:sessions archive --session-id "$SID"
ant beta:sessions delete  --session-id "$SID"
```